**Q: Can I ask the Claude for Government Analytics API for a whole year in one request? And how do I write the dates?**

One request covers at most 31 days, so longer spans take several. `starting_at` is required: an RFC 3339 timestamp with a UTC offset, such as `2026-10-01T00:00:00Z`. It can't be before July 1, 2026, or more than 365 days ago.

`ending_at` is not included in the range and can be at most 31 days after `starting_at`. This covers all of October 2026:

```text
starting_at=2026-10-01T00:00:00Z&ending_at=2026-11-01T00:00:00Z
```

Without `ending_at`, the range ends at the current time or 31 days after `starting_at`, whichever is earlier. It becomes required when you send `time_bucket_width`, the parameter that splits rows by day or hour. The API is in beta.